Riders text a city transit assistant all day. Nearly every message is "When is the next 14 bus?", yet some ask for a route with three transfers, a bicycle and a closed station. The developer tried picking one reasoning allowance for all messages and found it too slow for the first kind or too thin for the second.

Adaptive thinking on the Claude API removes that choice. For each request, Claude determines whether to think at all and how long to continue, so the developer sets no token budget. Hard trips get the reasoning they need, and routine lookups stay fast, which is why the feature suits mixed traffic.

```python
response = client.messages.create(
    model="claude-opus-5-6",
    max_tokens=16000,
    thinking={"type": "adaptive"},
    messages=[{"role": "user", "content": prompt}],
)
```

In this Python SDK call, `client` is `anthropic.Anthropic()` and `prompt` holds the rider's message.